A property management app uses Claude Opus 5 for two jobs: sorting tenant maintenance messages, and running an agent that makes demanding changes to its codebase. Sorting feels slower and costlier than it should, while the coding agent needs the best quality available.

The effort parameter, which controls how much the model thinks, is the tool for this. For Claude Opus 5 the default is `high`; the developer starts there and adjusts according to evals, the app's own test sets. The `low` and `medium` levels give strong quality at a fraction of the tokens and latency of higher settings, and they should be used liberally as the primary control for token cost and response time wherever quality holds. Message sorting is worth testing at those levels. For demanding coding and agentic work, like the codebase agent, the developer steps up to `xhigh`.